Anthropic's guide "The AI investment firm" describes three paths a firm can take after Claude has mapped a legacy system. The firm can upgrade the system in place, port it module by module, or rebuild it on a modern architecture. Whichever path it takes, the firm runs the old and new versions side by side to confirm that the outputs match.